The `close-management` skill in Anthropic's finance plugin lists five ways to shorten the month-end close. The first is to automate Level 1 entries (depreciation, prepaid amortization, standard accruals), Level 1 being the tasks in its dependency map that have no dependencies. The others are to pre-reconcile accounts during the month (continuous reconciliation), parallel-process independent reconciliations, set clear deadlines with consequences for late submissions, and use standardized templates to reduce reconciliation prep time.